Protocol errors and task execution errors are the two error reporting mechanisms for tasks in SEP-1686, the Model Context Protocol (MCP) Tasks proposal created 2025-10-20. A protocol error is a standard JSON-RPC error and covers protocol-level issues. A task execution error is a failure in the underlying request, meaning the request that the task wraps, and it is reported through the task's status. SEP-1686 is preserved as a historical record of the experimental tasks feature in the `2025-11-25` specification, so later protocol changes are not reflected in it.